Priyanka is writing a Go server that exposes her warehouse's inventory tools to AI assistants. When a client asks to be told about changes, she wants to confirm that the subscription is live, and her first draft replies with a homemade `{"ok": true}`.

The Model Context Protocol (MCP) 2026-07-28 schema defines a proper message for this: the `notifications/subscriptions/acknowledged` notification, which confirms that a `subscriptions/listen` subscription is established. Its parameters have the type `SubscriptionsAcknowledgedNotificationParams`, with two fields. `notifications` is required, has the type `SubscriptionFilter`, and reports which notification types the server agreed to honor. `_meta` is optional, has the type `NotificationMetaObject`, and is inherited from `NotificationParams`.

```ts
interface SubscriptionsAcknowledgedNotificationParams {
  _meta?: NotificationMetaObject;
  notifications: SubscriptionFilter;
}
```

Priyanka drops the homemade reply and always fills in `notifications`, because the params are incomplete without it.